**I like how readable the markitdown dump of a workbook is. I figured it's a fine basis for deciding which cells to change, right?**

No, and Anthropic's xlsx skill for Claude (in the anthropics/skills repository) warns against exactly that. The skill lists this command for a quick look at a sheet:

```bash
markitdown file.xlsx
```

The output has a `## SheetName` heading for each sheet, and the command reads `.xlsm` files as well. What it lacks is cell coordinates, so the dump does not show which cell address a given value occupies. For that reason the skill says not to plan edits from it. Creating or editing with formulas and formatting is assigned to `openpyxl` instead.